An IT consultant, Amara, looks after three clients who use Claude. One has a Claude Enterprise organization, one has a Claude Console organization, and the third has an organization managed through a cloud provider. She is building a single tool that reads each client's permitted network ranges and wants to know where it will work.

The IP Allowlist API, which exposes an organization's allowed address ranges through `GET /v1/organizations/ip_allowlist`, covers two of the three. It is available to Claude Enterprise organizations and Claude Console organizations. Organizations managed through a cloud provider cannot use it, so Amara should leave the third client out of this tool. The API is in beta: each request needs the header `anthropic-beta: admin-ip-allowlist-2026-10-22`, and a request without it, or from an organization not enabled for the beta, returns `404`.